**We added one new Agent Skill, and now two older Skills hardly ever activate. Nobody touched their files. What happened, and what test would have caught it?**

That pattern matches a coexistence failure. Coexistence is the evaluation dimension that asks whether introducing an Agent Skill degrades the Skills you already have. The typical cause is a new Skill with an overly broad description, which steals triggers that used to go to existing Skills.

Testing the new Skill only by itself doesn't examine this, so evaluate it next to your existing Skills before production approval. To fix the conflict now, narrow the descriptions or consolidate the Skills that overlap.